**From meeting content to tasks, briefs and summaries**

Turning the content of a meeting into meeting tasks is one job that an agent can take on in monday.com. Creating a campaign brief, producing a sprint summary, triaging requests and monitoring performance against service-level agreements (SLAs) are four more. The Claude marketplace listing for monday.com names all five as things agents can do with the monday.com AI Connector.